What the user sees and what the history stores are different things once the Claude API summarizes context server-side. The display needs a string, while the next request needs every block the response returned.

```python
reply = next(block.text for block in response.content if block.type == "text")

# Wrong: messages.append({"role": "assistant", "content": reply})
messages.append({"role": "assistant", "content": response.content})
print(reply)
```

The commented-out Python line would drop the `compaction` block, which subsequent requests must include. That block comes from compaction, available in beta on Opus 4.6+, Sonnet 4.6+ and Fable / Mythos 5/5.1/5.2.